A 0% attack success rate led Anthropic to retire one of its tests as saturated. Claude Sonnet 5, Claude Opus 5 and Claude Fable 5, running in the Claude Cowork harness with no probes or classifiers as added safeguards, resisted every attempt at prompt injection (hidden instructions meant to mislead an AI agent), according to Anthropic's report of August 26, 2026. The retired test was the initial evaluation that Anthropic had first built when it released the Claude in Chrome pilot.